**Where is MCP Apps formally specified?**

*I've worked with MCP for a while and I want to implement MCP Apps support myself. I assumed the SDK reference site doubles as the spec. Is that right?*

No, those are two separate resources. The technical specification for MCP Apps, the Model Context Protocol extension for interactive UI applications, is written for implementers and is kept on GitHub in the `modelcontextprotocol/ext-apps` repository. Its path there is `specification/2026-01-26/apps.mdx`, and the direct link is https://github.com/modelcontextprotocol/ext-apps/blob/main/specification/2026-01-26/apps.mdx.

The site you had in mind, https://apps.extensions.modelcontextprotocol.io/api/, is the API documentation, which covers the full SDK reference and API details. For your implementation work, read the specification, and keep in mind that MCP Apps is under active development.